A Claude Code cloud session, which runs Claude Code on a cloud VM, has four starting points: claude.ai/code in a browser, the Claude mobile app, the Desktop app with **Cloud** selected, and the terminal. The terminal command is:

```bash
claude --cloud
```

Once the session is running, you chat with it from claude.ai, the mobile app, or the Desktop app. Cloud sessions require Pro, Max, Ultra, Team, or an Enterprise seat that includes Claude Code.